**Troubleshooting Claude Code: Bedrock gateways and cloud auth refresh**

*A streaming request to Amazon Bedrock fails with an error that names a content type.*
Claude Code verifies that each Bedrock streaming response carries `application/vnd.amazon.eventstream`. A different type means a gateway or proxy is transforming the response, so Claude Code fails the request and reports the type it received. Fix the gateway so that it forwards the `Content-Type` header and the body unmodified. `CLAUDE_CODE_DISABLE_BEDROCK_CONTENT_TYPE_GUARD=1` skips the check on v2.1.208 or later, but correcting the gateway is the recommended route.

*The gateway strips the `Content-Type` header from Bedrock responses.*
If the gateway leaves the body alone, nothing needs changing. When the header is missing or empty, Claude Code assumes it was dropped from an otherwise unmodified response, decodes the body as Bedrock's binary event stream, and streaming keeps working.

*The gateway strips the header and also re-emits the stream as server-sent events.*
This is the only case for `CLAUDE_CODE_DISABLE_BEDROCK_CONTENT_TYPE_DEFAULT`. With it set to `1`, Claude Code reads the header-less body as server-sent events. It needs v2.1.239 or later.

```bash
export CLAUDE_CODE_DISABLE_BEDROCK_CONTENT_TYPE_DEFAULT=1
claude
```

*A Claude Code process waits while another process runs the auth refresh command.*
A process holds off on its `awsAuthRefresh` or `gcpAuthRefresh` command while a different process is running it. To have the process run the command itself without waiting, set `CLAUDE_CODE_DISABLE_AUTH_REFRESH_LOCK` to `1`, which requires v2.1.286 or later.